A user asking Claude for help with a commit message matches the triggers in this Agent Skill metadata:

```yaml
description: Generate descriptive commit messages by analyzing git diffs. Use when the user asks for help writing commit messages or reviewing staged changes.
```

A user who wants an .xlsx file or tabular data analyzed matches this one:

```yaml
description: Analyze Excel spreadsheets, create pivot tables, generate charts. Use when analyzing Excel files, spreadsheets, tabular data, or .xlsx files.
```

Both work because they pair concrete capabilities with specific triggers. They are the `description` fields of a Git Commit Helper Skill and an Excel Analysis Skill, respectively.